The technical lead at a young tutoring startup has to pick a language model for a product aimed at college courses. He looks for a company in the same field that compared options before committing.

Pensive, which builds AI teaching assistants for higher education, did that comparison. After evaluating multiple AI models, it chose Claude for the majority of its product features, not all of them, based on performance in educational contexts. Co-founder Yoonseok Yang gave the reason in Pensive's Claude case study: “Claude is consistently the most accurate and reliable model in quality and cost.” The statement is Yang's judgment from Pensive's own evaluation. The versions the case study names in its accuracy results are Claude 3.5 Sonnet and Claude 3.7 Sonnet, so the lead knows which models those figures cover.